The Claude for Manufacturing plugin from Anthropic is laid out in three parts. `skills/` holds the seventeen skills; each has `SKILL.md` as its entry point and keeps detail in its `reference/` folder. `shared/` holds the rules every skill links (approval gates, computed figures, replies and saved pages, live dashboards), the contracts in `shared/contracts/` and the plant setup script in `shared/scripts/`. `.claude-plugin/` and `.mcp.json` hold the plugin manifest and the one declared connector, Autodesk Fusion.